Late one evening an independent security researcher, Lucia, thinks she has found a flaw in an AI agent that acts on people's accounts. She wants to know where to send it, whether good-faith work is protected, and whether valid findings are rewarded.

The agent is Claude Duet, and it is in scope of Anthropic's public bug bounty program. The program rewards valid reports. It also offers safe harbor for good-faith research, under Anthropic's responsible disclosure policy.

Lucia should report the issue through Anthropic's bug bounty program on HackerOne. Anthropic invites such reports in its post "Claude Duet safety, privacy, and security", which says: "If you find a security vulnerability, we want to hear about it."